**Working with WeWeb tables through Claude**

Rows, columns, constraints, views and integrations for tables each have a matching tool in one Claude marketplace listing. A new row maps to `addRowToWeWebTable`, a new column to `addWeWebTableColumn`, and a constraint to `addWeWebTableConstraint`. Views map to `createTableView`, and integrations are split between `createTableIntegration` and `createTableViewIntegration`. The listing that carries these six data tools is the WeWeb plugin, at claude.com/marketplace/plugins/weweb, which brings WeWeb's no-code editor to Claude.